Priya is building a Go service for a translation agency. Her code has already started a working session, and now she wants to give that session a file. She types `New`, as she did when creating the session, and the compiler rejects it.

In the Anthropic Go SDK (anthropic-sdk-go), session resources live under the beta service `client.Beta.Sessions.Resources`, and the method that attaches a file resource is called `Add`. It takes a context, the session's ID and an `anthropic.BetaSessionResourceAddParams` value:

```go
var params anthropic.BetaSessionResourceAddParams // fill in before calling
file, err := client.Beta.Sessions.Resources.Add(ctx, sessionID, params)
```

The call sends POST /v1/sessions/{session_id}/resources. On success, `file` is a `*anthropic.BetaManagedAgentsFileResource`. Priya replaces `New` with `Add`, and the line compiles.